Three deletions and one substitution bring the beta headers of a Claude Opus 4.1 integration up to date for Claude Opus 5.6. The substitution concerns fine-grained streaming, which is now requested per tool: wherever the Messages API code sent `fine-grained-tool-streaming-2025-05-14`, drop it and mark every user-defined tool that needs the behavior with `eager_input_streaming: true`. The deletions are these headers:

- `interleaved-thinking-2025-05-14`
- `token-efficient-tools-2025-02-19`
- `output-128k-2025-02-19`